**We pushed a Claude Desktop update to our Macs in the middle of the workday. People say their existing window is fine but new windows won't work. What happened?**

That's a known effect of installing over a running app on macOS. When you install new versions of Claude Desktop with your own tools in a third-party (3P) deployment, do it while the app isn't running. If the install lands while it's open, new windows and some features may fail even though the open window still works.

To clear it up, have people quit and reopen Claude Desktop, or click **Relaunch to update** where it shows in the sidebar. That option appears when `disableAutoUpdates` is set. Ask them to do this soon after the install, because the failures can continue until they do.